Before rolling Claude Code out to her group, a platform engineer named Ingrid wants to know exactly how the team's written project instructions reach the model. A colleague has guessed that they get condensed, or spliced into the system prompt, and she worries that rules near the bottom could be cut off.

Neither guess matches how Claude Code handles `CLAUDE.md`, the markdown file that carries project instructions. At session start, Claude Code reads the `CLAUDE.md` files at and above the working directory. It delivers them to Claude as a user message placed immediately after the system prompt, not embedded inside the system prompt. The content is neither summarized nor truncated, so the last rule arrives in the same words as the first. Files in subdirectories are the exception on timing: they load later, on demand, when Claude reads files in that subdirectory.